**Postmortem: an overstated savings claim for a Claude support agent**

This is a hypothetical case from an eval-driven search to lower the cost of a Claude-powered support agent.

*What happened.* The team made three selections in a row, combined the gains each one had scored, and announced the total as the project's saving. One adopted change was a prompt edit predicted to cut tool calls. The bill fell in that round, tool calls stayed flat, and the edit was kept anyway.

*Error 1: a gate was waived.* A candidate prompt edit, effort cut or model swap is adopted only when it clears all three gates registered before round 1, namely quality band, cost margin and mechanism. This edit cleared quality and cost, which is two of three and therefore not enough. A saving that arrives by a route other than the predicted one is an unexplained confound, and it will not survive contact with production. The edit should have been rejected.

*Error 2: the wrong number was reported.* Each round's winner was scored on the data that had chosen it. Three sequential selections of that kind overstate the combined win, so per-round scores cannot serve as the result.

*Corrective actions.*

- Remove the prompt edit that failed the mechanism gate.
- Run the final joint confirm, Step 5 of the search order. It re-samples effort around the chosen point at n>=3 and tests the full (model, prompt, effort) configuration, on held-out cases if any exist.
- Judge that confirm by the same three gates used for single changes, registered before it fires.
- Publish the confirm's number as the headline in place of the combined figure.